**Duplicate properties no longer rejected inside SDK unions**

A repeated property name inside a union can pass without rejection even when a caller's own `JsonSerializerOptions` sets `AllowDuplicateProperties = false`. Likewise, a custom `JsonConverter<JsonElement>` is not asked to handle the union's value. Both effects apply only when a union is deserialized with caller-supplied options, not to reads made through the client. They came from a speedup on 2026-12-07, when version 13.18.0 of the Anthropic C# SDK made unions read JSON as models do.